**How can I pull just the summary out of Claude's reply, without extra text around it?**

Combine XML tags with a stop sequence, which is a string that ends generation when Claude reaches it. In the Claude Cookbook summarization guide, the prompt tells Claude to wrap its entire summary in `<summary></summary>` tags, and the Python SDK request names the closing tag as the stop sequence:

```python
response = client.messages.create(
    model="claude-sonnet-5-5",
    max_tokens=8192,
    messages=[{"role": "user", "content": prompt}],
    stop_sequences=["</summary>"],
)
```

The opening tag marks where the summary begins, so your code can strip anything before it. The stop sequence ends the output once the summary is finished. The guide keeps using this pairing in its later summarization techniques.